Asking Claude to map where an organization keeps its information is the advised first step before moving on to fundraising, marketing, hiring, or board support work. The map comes first because the remaining skills build on it. This advice applies to the Claude for Nonprofits plugin, the bundle of skills and connectors announced in the Claude changelog.